Cache reads are lower than expected on a network-diagnostics agent that probes routers over many tool rounds. The culprit is its reminder logic, which moves a single hint from the old position to the end of the conversation on every request, rewriting history each time.

Turn-scoped system messages in the Claude Messages API avoid the rewrite. The agent appends a fresh `role: "system"` message with `clear_at: "next_user_message"` after the tool results and leaves old copies untouched. Old copies are cleared once a later user message exists, so they render nothing. Since earlier messages don't change, the prompt cache keeps matching. On models with preserved thinking, later thinking blocks stay valid too; dropping or editing a cleared message there can lead to a 400 error.

This beta requires the `mid-conversation-system-clear-at-2026-08-21` header and runs on the models and platforms that support mid-conversation system messages.